A Markdown response from an MCP tool should consist of the Markdown text alone, while a JSON response should carry its data twice: once as structured data and once as a text block produced by `JSON.stringify`. This is the advice of the SDK v2 Node/TypeScript guide in Anthropic's mcp-builder skill. Its reason is a SHOULD-level statement that the guide attributes to the MCP spec, under which the same data is expected in JSON-serialized text whenever a result includes the field called `structuredContent`.